`cascaded_agent_ids`, on a `ccr_agent_deleted` activity from the Claude API's GET `/v1/compliance/activities`, lists Slack channel agents deleted along with their workspace's Claude Code agent. Each listed agent normally also has its own deletion event, whose `cascaded_from_agent_id` is the parent's `agent_id` and whose date can be later. Earlier deletions may have no such events, and others may lack some. On an event with `cascaded_from_agent_id` set, `cascaded_agent_ids` is always empty and `cascaded_agent_ids_truncated` is always false. Counting distinct IDs across `agent_id` and `cascaded_agent_ids` avoids counting a deleted agent twice.